A hook script written in bash has to read values out of a configuration file, and Tomasz, a release engineer, is unsure how to do that without corrupting the file when he writes back to it. The plugin-settings skill in Anthropic's plugin-dev toolkit for Claude Code plugins addresses both concerns. For reading, it covers parsing techniques for bash scripts using sed, awk and grep patterns. For writing, it covers atomic file updates and validation. It also explains temporarily active hooks, built with flag files and quick-exit, along with gitignore and lifecycle management for the settings files. To see the techniques in working plugins, Tomasz can study the skill's real-world examples, which come from the multi-agent-swarm and ralph-loop plugins.